**Logged in as admin with `ant`. How does my SDK script get that token?**

*Do I paste it somewhere, or does it depend on which profile is selected?*

Export it as `ANTHROPIC_AUTH_TOKEN` in the shell where you make your Claude Admin API requests. Once it is exported, the Anthropic SDK and the `ant` CLI send it on every call from that shell, whichever profile is active. Unset `ANTHROPIC_API_KEY` first: while that variable is set, both clients use the key and not the token.

```bash
unset ANTHROPIC_API_KEY

ant auth login --profile admin --admin
export ANTHROPIC_AUTH_TOKEN=$(ant auth print-credentials \
  --profile admin --access-token)
```

The token carries the organization-wide `org:admin` scope and is short-lived, so rerun the `export` command if requests start returning 401.